Centralized management is a Claude feature, available in beta on Enterprise plans, that gives a company's parent organization its own admin console at admin.claude.com. The parent organization represents the company and sits above its individual Claude organizations, called child organizations. In the console, company-wide settings such as single sign-on (SSO), directory sync (SCIM), verified domains and groups are managed once for every organization. Those controls already applied at the parent level, but before enrollment they were managed from child organization admin settings.